A museum audio-guide company has four regional teams that send Claude the same long exhibit catalog. While the company ran on Amazon Bedrock, the teams all benefited from one stored copy of that opening text. After a move to Claude Platform on AWS, with one workspace per team, each team's first request pays to store the catalog again.

This follows from how Claude prompt caching, which lets the API resume from a stored prompt prefix, is isolated. On the Claude API, Claude Platform on AWS and Microsoft Foundry, each workspace builds its own cache. On Amazon Bedrock and Claude Models on Google Cloud (Google managed), the boundary is the organization only. Across organizations nothing is ever shared, even for identical prompts, so a partner museum with its own organization would also build its own cache. The developer should expect separate cache writes for each workspace.